**Where's the switch for automatic plugin updates in Claude Code? I want it on for my team's marketplace and off for another one.**

The switch is set per marketplace, so that mix is easy. A marketplace is the catalog your plugins were installed from, and its auto-update setting controls whether those plugins update automatically. From inside a Claude Code session:

1. Run `/plugin`.
2. Go to the **Marketplaces** tab.
3. Select the marketplace, which opens its menu.
4. Turn auto-update on or off.

Do this once for your team's marketplace to enable it, then again for the other marketplace to disable it.